# Test plan: how a Claude Tag client should handle rejected changes

This plan covers a client for the Claude Tag API (beta, Claude Enterprise organizations only). Two fixtures are needed: an ordinary Slack channel, and a group direct message in which Claude has been used.

## Group direct message cases

Claude's use in a group direct message gives it an ID, a place in lists and a readable record. Its Slack ID is shaped like a channel's and the object has no distinguishing field, so the client can't filter it out in advance. It learns the truth from the error message of a rejected change.

| Test | Expected result |
| --- | --- |
| Setup request, no settings object, already set up | `200`, same as a read |
| Setup request for a second group direct message that isn't set up | `400` |
| Setup request that carries settings | `400` |
| Update that carries settings | `400` |
| Attach a Claude Tag Bundle | `400` |
| Detach a Bundle that a person attached | Allowed |
| Removal | `400`, no `error_code`; the client skips it |

Assert that the client surfaces the error message text rather than only the status.

## Ordinary channel cases

These assume an organization that can turn Claude off through the API.

- **Claude on by the channel's own setting:** removal returns `400` with `slack_channel_enabled`, and the channel remains.
- **Claude on by inheritance:** the same error appears. Assert that the client turns Claude off on the channel itself and leaves the workspace alone.
- **Simulated `503`:** the API returns this when it can't read the settings that tell it whether Claude is on. Nothing is removed, so assert that the client sends the request again.